Three scripts in the sandbox of a hiking-trail guide's agent reach the Claude API. One rates trail difficulty while the agent waits for the answer, one is a self-hosted worker, and one writes a weekly digest that the agent never reads.

In Claude Managed Agents (beta), each call that must leave a `limited` cloud sandbox gets a new home based on its purpose. The difficulty rating is needed during the session, so it becomes a narrow custom tool, which the company's application runs and whose input it checks. The self-hosted worker runs on the company's own infrastructure. The digest fits no special category and moves to a developer's machine, CI or the company's servers, which is also where calls that save vault credentials go. Calls that pass work between agents have one more option, multiagent orchestration, under certain conditions.